Marta, a data engineer, notices that her long Claude Code turns always break at about the same point, around twelve and a half minutes into Claude's thinking. Nobody on her team configured such a limit. Her company routes Claude Code through a Claude apps gateway, with an upstream other than `provider: anthropic`.

The timing comes from a default. Claude Code's `CLAUDE_STREAM_IDLE_TIMEOUT_MS` is `300000` unless someone changes it, and at that value a stream can stay on pings alone for about 12.5 minutes. Such a stream delivers its first response event, `message_start`, and then only pings while Claude thinks. Claude Code ends it, then retries without streaming. Marta's gateway administrator can extend the window by raising `CLAUDE_STREAM_IDLE_TIMEOUT_MS` in a gateway policy, to a value that covers the longest thinking pause.